**Enumerating and removing organization plugins in Rust**

When an organization's plugins need to be reviewed and an unwanted one removed, Anthropic's Rust SDK covers both steps. The overview arrives as `Page<Plugin>` from `GET /v1/organizations/plugins`, and the removal goes out as `DELETE /v1/organizations/plugins/{plugin_id}` and answers with `DeletedPlugin`. The methods behind them live on `client.organization().plugins()`: `list` takes `PluginListParams`, and `delete` takes `PluginDeleteParams`.

```rust
// params: PluginDeleteParams
client.organization().plugins().delete(params).await
```